# Worked Example: Reading One QuickBooks Register Row

The month-end-prep skill, from Anthropic's small-business plugin (anthropics/knowledge-work-plugins), includes a reference that explains the fields of a QuickBooks transaction register. Consider a hypothetical row:

| Field | Example value |
|---|---|
| `TxnType` | Expense |
| `Amount` | a negative number |
| `AccountRef.name` | "Ask My Accountant" |
| `Memo` | empty |
| `AttachmentCount` | 0 |
| `PrivateNote` | "bank feed" |

**Type, sign and date.** `TxnType` names the kind of transaction, such as Invoice, Payment, Expense or Deposit. In most QuickBooks exports a negative `Amount` is an expense and a positive one is income, so the sign agrees with the type here. The row's `TxnDate` would give the transaction date, which the reference distinguishes from the posting date.

**Category.** `AccountRef.name` holds the general ledger account category. "Ask My Accountant" is the built-in QuickBooks category for "I don't know", and the skill tells Claude to flag it as uncategorized. The same flag applies to "Uncategorized Income", "Uncategorized Expense", "Uncategorized Asset" and a blank or null value.

**Counterparty and description.** `EntityRef.name` would identify the vendor or customer. `Memo` is free text, and it is empty in this row.

**Receipt.** An `AttachmentCount` above 0 means that QuickBooks has a receipt attached. This row's count is 0, so it shows none.

**Origin.** The reference says bank-feed transactions carry "bank feed" or similar wording in `PrivateNote`, whereas manual entries often have no memo. Neither trait indicates a problem by itself, though it helps explain why a receipt might be absent.

The outcome is one uncategorized flag, triggered by the account name.